**`$client->beta->skills->delete()` in the Anthropic PHP SDK**

`$client->beta->skills->delete($skillID)` deletes a Skill together with all of its versions. This behavior began with version 0.45.0 of the Anthropic PHP SDK on 2026-08-31; before that, the call was refused while any version of the Skill existed. The return type changed in the same release, from `SkillDeleteResponse` to `Anthropic\Beta\Skills\BetaDeletedSkill`.

```php
// Returns Anthropic\Beta\Skills\BetaDeletedSkill
$deleted = $client->beta->skills->delete($skillID);
```